A continuous-improvement engineer has seen reports go wrong before because one system stamped local time and another carried a zone. Setting up the Claude for Manufacturing plugin, he wants to know where such things get settled. That is Step 4 of the `onboarding` skill, the time interview. Claude is told to capture each data source's timezone and whether its timestamps are zone-aware (they carry a timezone) or naive (they do not). After that come the shift pattern, the production-day boundary, cross-midnight attribution and the plant's definition of planned production time. The skill calls this "the highest-risk configuration in the plugin". The full procedure, including how to read each result, is in `reference/time-config.md`.